**Ownership confirmation before adding a customer's EFS key**

Ownership confirmation is the first thing a platform does with key values returned by an Enterprise Frontier Safeguards (EFS) customer on Claude Platform. It establishes that the AWS account, Google Cloud project or Azure tenant in those values is really the customer's. The evidence should come from the platform's own records or from a contact it already trusts. Anthropic doesn't check who owns a key, and the owner controls the encryption of the customer's data.